Missing thinking in a response to a request that set `budget_tokens` points to two things worth checking. First, does the final assistant turn in the request open with a thinking block? If not, the Claude API runs the request with thinking off. Second, is the response prefilled? On models that accept prefill, that also results in thinking off. These are rules of extended thinking, Claude Platform's deprecated `"enabled"` type, under which Claude otherwise begins every assistant turn by thinking.